After a long chat with an AI agent about a new checkout flow, a product-minded developer at an online bookshop has plenty of ideas but nothing her team can track or build from. She wants to get from talk to finished work.

The Matt Pocock's Skills plugin in the Claude marketplace has three skills for this stretch:

```
/to-spec
/to-tickets
/implement
```

`/to-spec` turns a conversation into a formal spec. `/to-tickets` breaks plans into trackable tickets. `/implement` builds from specs with TDD, short for test-driven development.

The listing describes spec/ticket generation as converting conversations into actionable work items, which is the gap she faces. It also counts specs among its remedies for architectural decay. Before using these skills she would run `/setup-matt-pocock-skills` once in the repo, which configures issue tracking and documentation paths.